**Coming from budgeted thinking, I know the turn rules by heart. Which of them change once I use `"adaptive"`?**

Two turn-structure rules relax on the Claude API, for example when Claude Opus 4.6 moves from extended thinking (`thinking.type` `"enabled"` with `budget_tokens`) to adaptive thinking.

The first is timing. Under extended thinking, Claude thinks at the start of each assistant turn. Under adaptive thinking, it thinks when the request calls for it, so thinking is no longer tied to the opening of every turn.

The second is block order. Extended thinking requires the final assistant turn to start with a thinking block. Adaptive thinking allows that turn to start with any block. Code that counts on a thinking block in every response needs updating to match.